`undo_edit` is a text editor tool command, and any code that uses it must be removed when migrating from Claude Opus 4.1 or earlier to Claude Fable 5.2. The text editor itself moves to its latest version and takes the name `str_replace_based_edit_tool`. The code execution tool and the computer use tool move to their latest versions in the same step.